`/status`, run in a Claude Code terminal or VS Code session, helps explain why Claude can't fetch any web page. Check two of its lines. If `Organization configuration` lists `HIPAA`, the WebFetch tool is off. If `Organization policy` reports that the policy didn't load and names web fetch, follow any fix that the line names. In the policy case no restart is needed: WebFetch becomes available again once a policy that allows it loads.